A task can keep passing while it goes through an extra agent, so scores alone can miss an unintended effect. The "Paths that changed" list printed by `compare.py` shows such moves. Using `--exclude` on the main agent and the removed agent leaves only what was not intended, and those tasks' traces get opened. The report covers the cost in model calls and tokens and whether the unchanged system varies the same way between reps. Where rows lack a record of which agents ran, the list is absent and routes are declared unchecked. This check follows every change in Anthropic's `single-agent-loop` skill, in single-agent-loop-kit.